**Active tunnels: two conditions, two surfaces, one exclusion**

An active MCP tunnel on Claude Platform (research preview) meets two conditions: it has an active CA certificate, and its tunnel stack, the cloudflared connector and proxy running in your network, is connected. From then on, the upstream Model Context Protocol (MCP) servers behind it are reachable from Claude Managed Agents and from the Messages API. The reach stops there for tunnels created through the Claude Console: they are not available as connectors in claude.ai.